`doc`, `input_schema` and `call` are what a tool class fills in when it inherits from `Anthropic::BaseTool` in the Claude API's Ruby SDK. Such classes feed the tool runner, a beta helper that executes tools when Claude calls them. `doc` sets the tool description, `input_schema` names the class that declares the expected parameters, and `call(input)` holds the code that runs. The SDK converts the declarations to JSON schema automatically.

```ruby
class CalculateSumInput < Anthropic::BaseModel
  required :a, Integer, doc: "First number"
  required :b, Integer, doc: "Second number"
end

class CalculateSum < Anthropic::BaseTool
  doc "Add two numbers together"
  input_schema CalculateSumInput

  def call(input)
    (input.a + input.b).to_s
  end
end
```